Made-up incident conversations serve as test fixtures in the On-Call Kit, which Anthropic publishes on GitHub as anthropics/oncall-kit. Such a thread follows the shape of a real incident channel, moving from an alert through investigation, root cause and fix to resolution. One example opens with a bot alert at 02:52 on 2026-07-03, traces an error spike to a release that the canary check missed, and closes with a rollback and "metrics back to baseline." That thread describes no real outage: it carries the label "FICTIONAL — test fixture" and is stored as INC-2041.md under `test-fixtures/corpus/threads/`.